**Q: Same cases, same grader every round. Isn't that all it takes for my Claude app's eval rounds to be comparable?**

A: It isn't, because execution semantics matter too. If the serving platform or the harness changes environment reuse, batching or defaults partway through, earlier and later rounds can no longer be compared. For the whole hill-climbing loop (change the app, re-run the fixed eval, repeat), pin the eval runner along with its dependencies. Then verify the semantics you rely on instead of assuming them. For example, if the eval depends on one environment per case, confirm from the run artifacts that this is what happened.